If a quiet Claude API stream on Node.js is still held to 5 minutes after you lengthened the SDK's idle limit, the remaining cap belongs to Node's `fetch`. The Anthropic TypeScript SDK option `streamIdleTimeout` does not reach it. The runtime's limit is raised by creating an `Agent` (imported from `undici`, version 7) with a larger `bodyTimeout` and supplying it as `dispatcher` inside the client's `fetchOptions`.

```typescript
import { Agent } from "undici"; // version 7

const fifteenMinutes = 15 * 60 * 1000;

const client = new Anthropic({
  streamIdleTimeout: fifteenMinutes, // SDK limit
  fetchOptions: { dispatcher: new Agent({ bodyTimeout: fifteenMinutes }) } // Node limit
});
```